Three or more iteration cycles with no meaningful progress toward product-market fit benchmarks is the point at which a startup founder is advised to diagnose before choosing a next step. The recommended tool for that diagnostic is Claude. This threshold and advice come from the MVP stage chapter of "The Founder's Playbook: Building an AI-Native Startup," a guide published by Anthropic, where MVP stands for minimum viable product.